**The scan step in the Claude Security pull request workflow**

`anthropics/claude-plugins-official/plugins/claude-security` is the action that the scan step uses in the sample pull request workflow of the Claude Security plugin for Claude Code. It receives the Claude API key through `anthropic_api_key`. Before it comes an `actions/checkout@v5` step, which must be kept as it is.

```yaml
- uses: actions/checkout@v5
  with:
    ref: ${{ github.event.pull_request.head.sha }}
    fetch-depth: 0
    persist-credentials: false

- id: claude-security
  uses: anthropics/claude-plugins-official/plugins/claude-security
  with:
    anthropic_api_key: ${{ secrets.ANTHROPIC_API_KEY }}
```